**Two Python SDK releases that flagged older models as deprecated**

Between April and June 2026, the Anthropic Python SDK flagged three Claude models as deprecated, in two separate steps. The later step, on 2026-06-05 in version 0.106.0, covered Claude Opus 4.1. The earlier step, on 2026-04-14 in version 0.95.0, covered a pair of models: Claude Opus 4 and Claude Sonnet 4.